**Checking one-hour cache writes for every model a gateway serves**

After enabling one-hour prompt caching in a Claude apps gateway policy, an administrator can test the result from Claude Code. The account used has to be one that the policy matches. Once signed in, look at the TTL applied to cache writes, and use `--model` to run the same test on each served model. This procedure confirms that the policy's `promptCacheTtl` key has taken effect.